**Data retention**, a page that each workspace has in the Claude Console, holds the settings for turning on Enterprise Frontier Safeguards (EFS) in an eligible existing workspace. Select **Enterprise Frontier Safeguards**, choose your bucket for both storage settings, add your key if you use one, and save. Should the page ask about your end users, answer the way you would when creating an EFS workspace. Enabling EFS also turns on Access Transparency, the Compliance API record of Anthropic personnel's access to your data, permanently for that workspace.